The Zoom RTMS handshake signature is an HMAC-SHA256 digest over a comma-joined message of three values: the client ID, the meeting or session ID, and the stream ID. The client secret is the key, and the result is hex-encoded. The partner-built Zoom plugin's RTMS guide in anthropics/knowledge-work-plugins shows it in JavaScript, where `payload` is the webhook payload:

```javascript
const idValue = payload.meeting_uuid || payload.session_id;
const message = `${clientId},${idValue},${streamId}`;
const signature = crypto.createHmac('sha256', clientSecret)
  .update(message)
  .digest('hex');
```